**Nine fields in the response, and a tenth that comes and goes**

Most responses describing a Claude API organization webhook endpoint, a beta feature, hold nine fields. This example subscribes to two user profile events, which can be registered although Anthropic doesn't deliver them:

```json
{"id": "wep_011CZkZDf8HnUq2mTxRbVn4s", "url": "https://example.com/anthropic-webhooks", "name": "Enforcement actions", "description": "", "enabled_events": ["user_profile.enforcement_action_opened", "user_profile.enforcement_action_resolved"], "state": "enabled", "disabled_reason": "", "created_at": "2026-10-20T19:00:00Z", "updated_at": "2026-10-20T19:00:00Z"}
```

A tenth field appears solely when you create the endpoint or replace its secret. Its value begins with `whsec_`, and those responses are the moments to save it in secure storage. That field is `signing_secret`.